To limit where Claude Code self-hosted runners and their sessions can connect, an operator applies default-deny egress at the organization's own network boundary. A separate list needs attention before any runner or session container starts. It must hold their public egress addresses, the orchestrator host's address if on-demand runners are used, and the proxy's outbound address if a self-hosted Agent Proxy is in place. That list is the organization's IP allowlist, and the step applies only where IP allowlisting is enabled. Don't count on it to control runner or session traffic. Self-hosted environments are a public beta for Team and Enterprise plans.